# Design note: what three bubblewrap fixes for Claude Code cost in security

Claude Code's Bash sandboxing restricts the write locations and network hosts available to Claude's shell commands, and on Linux it needs the `bubblewrap` package. Three fixes that get bubblewrap working each weaken a protection, with different scope and duration.

**AppArmor profile for bubblewrap (Ubuntu).** This is the fix when AppArmor stops bubblewrap, or when sandboxed commands fail with `apply-seccomp: write /proc/self/setgroups`. The exposure reaches beyond Claude Code, since other programs can also use bubblewrap to bypass Ubuntu's security restriction on user namespaces. It lasts until the profile is removed. The following command removes it and re-enables Ubuntu's own profile if that was disabled, and the computer needs a restart afterward:

```bash
sudo rm -f /etc/apparmor.d/bwrap /etc/apparmor.d/disable/bwrap-userns-restrict
```

**Lifting the restriction with `sysctl` (Ubuntu).** This is the second step, used when the restriction still stops bubblewrap. The profile comes before it, except where managed settings set `sandbox.bwrapPath` to a path other than `/usr/bin/bwrap`, in which case the profile step is skipped.

```bash
sudo sysctl -w kernel.apparmor_restrict_unprivileged_userns=0
```

Claude Code must be restarted after the command. Every program on the machine is freed from the restriction until the computer restarts.

**The `sandbox.enableWeakerNestedSandbox` setting (containers).** Running Claude Code in an unprivileged container can make bubblewrap print `Can't mount proc on /newroot/proc`, and this setting addresses that error. The cost is that process information the sandbox would normally hide becomes exposed.